"Why bother?" Tomas asked his teammate. Their users could already type "reformat the report.pdf in markdown" to Claude and get something usable, so adding anything to their Model Context Protocol (MCP) server for the same job seemed like wasted effort.

Tomas is half right: users can ask Claude to do most tasks directly, and the results are decent. The case for defining an MCP server prompt, a ready-made instruction template that clients can call up, is quality. A specialized prompt that has been thoroughly tested, deals with edge cases and follows best practices gives much better results than a one-line request typed on the spot. For their reformatting job, the team should write a dedicated prompt, try it on their awkward documents, refine it and publish it on the server.